**Briefing: how much setup time to give the commercial-legal plugin**

**What the plugin keeps.** Anthropic's commercial-legal plugin, in the claude-for-legal repository, maintains four things: a practice profile with playbook positions for the team's side and an escalation matrix, a renewal register with cancel-by dates, a deviation log, and a playbook proposal queue. It runs NDAs, vendor agreements, SaaS subscriptions and renewals against that playbook and matrix.

**Why setup matters.** The plugin's cold-start interview writes a plain-text file, and all of the plugin's commands read from it. The skill that runs the interview warns that a generic configuration gives generic output: default playbook positions, a default escalation matrix, a default house style, and "a review that feels like it was written for someone else's contracts team." By its account, outputs fit better the more specific the answers are, and it names the real LoL (limitation of liability) cap, real escalation thresholds and real one-thing deal-breaker as examples.

**What 2 minutes buys.** Quick setup records role, practice setting, jurisdiction and whether the playbook side is sales or purchasing. Playbook positions, escalation thresholds, LoL cap, indemnity direction and house style receive working defaults.

**What 15 minutes adds.** Full setup captures the team's actual positions on LoL, indemnity, DPA (data processing agreement), term and governing law, calibrated to its side. It also collects the one-thing deal-breaker, a full escalation matrix with dollar thresholds and automatic escalations, house style, the destination for renewal alerts, and positions extracted from signed agreements.

**Reversibility.** The interview tells users that everything they answer can be changed later.